Kenji develops a language-tutoring app for Windows. Learners should see the tutor's own words on the left of the screen and the translated version on the right, so he has to tell the two streams apart.

The Zoom Windows Meeting SDK delivers them through separate callbacks on its caption event interface, `IClosedCaptionControllerEvent`. The Zoom plugin's Windows captions guide declares them as follows:

```cpp
virtual void onOriginalLanguageMsgReceived(
    ZOOMSDK::ILiveTranscriptionMessageInfo* messageInfo
) override;

virtual void onLiveTranscriptionMsgInfoReceived(
    ZOOMSDK::ILiveTranscriptionMessageInfo* messageInfo
) override;
```

`onOriginalLanguageMsgReceived` is called when the original, untranslated message is received. `onLiveTranscriptionMsgInfoReceived` is called when a translated transcription message is received. Each receives the same kind of argument, an `ILiveTranscriptionMessageInfo*`, so the signature alone does not separate them; the callback name does. Kenji sends the first callback's content to the left pane and the second's to the right.